**Before anyone has attested**

Picture an organization where no one has recorded any attestation yet. Its automatic controls still get verdicts from the Claude Compliance API Security posture endpoint: those whose checks succeed are rated `passed` under `passed`, `matches_profile` or `exceeds_baseline`, and those whose checks fail are rated `failed` under `failed` or `review`. Its manual controls have no attestation to rate them, so each receives the rating `not_attested`. Their `status` is `not_attested`, or `attestation_not_enabled` when attesting to that control is impossible for anyone.